**Claude Code 2.1.208 resource reductions**

Claude Code 2.1.208, released July 14, 2026, cut CPU, memory and disk use. It cached tool-pool assembly in print/SDK sessions with many MCP tools, which made tool rounds up to 7x faster at high tool counts. It bounded the file edit read cache to 16 MB, where the cache had pinned up to 1,000 full files. It also pruned superseded file-history backups, which bounded checkpoint disk usage and made transcripts up to 79x smaller in edit-heavy sessions.